**My cleanup script fires parallel DELETE requests to clear a Plugin's installation settings for a dozen RBAC Groups in Claude Enterprise, and some come back 503. Is parallelizing a bad idea here?**

For a single Plugin, yes. Each call to Remove Plugin Installation Setting (`DELETE /v1/organizations/plugins/{plugin_id}/installation_settings/{target}`) counts as one of that Plugin's installation-setting writes, and all such writes should go out one at a time. When several reach the server together for the same Plugin, it works through them in sequence, and it can answer some with `503` and the header `x-should-retry: true` without applying them. Change the script to wait for each response before sending the next write for that Plugin. For any request that gets this 503, pause a second or two and resend it.